**When two worktree branches conflict at merge time**

Isolated workspaces keep parallel Claude Code instances apart while they work, but their branches can still conflict when merged into main. Branches `feature_a` and `feature_b`, each developed in its own Git worktree (a complete copy of the project in a separate folder), might have changed the same code. You can ask Claude Code to handle this as part of the merge. It is able to resolve merge conflicts automatically, working from what it understands about each branch's changes.